Teams that find themselves re-explaining their conventions to Claude in every conversation, or that want one workflow run identically each time, can package that workflow once. The instructions, scripts, and resources go into a folder, and Claude loads that folder whenever a task calls for it. This packaged folder is what Claude's products call a skill.